**Q: Say someone subscribes to a Slack channel's events through an MCP server, and a week later they get kicked out of the channel. I assumed permissions are only checked once, when subscribing. Do they keep getting messages?**

They shouldn't. Besides the check at subscribe time, SEP-3415 (the MCP Events extension proposal, created 2026-10-05) says the server SHOULD periodically re-verify a subscriber's permissions at delivery time. If it finds that access was revoked, for example because the user was removed from the Slack channel, the server terminates the subscription. It does so with the termination signal for the subscription's delivery mode, which is poll, push or webhook. The re-verification is periodic and is a SHOULD-level requirement, whereas the subscribe-time check is a MUST for authenticated callers.